**Exit code `130` of the MCP Inspector CLI**

Exit code `130` means that a `--load` run of the MCP Inspector CLI, which calls an MCP server repeatedly and concurrently to measure latency and errors, was interrupted by Ctrl+C or SIGTERM. The summary of the calls that completed is printed first. The single-line JSON error envelope that the CLI writes to stderr carries `interrupted` as its `code`.